One customer question at an auto repair shop can trigger six API requests, as the diagnostic agent looks up parts and service bulletins. The developer allows two check-ins with a stronger model and budgets for twelve: two per request.

The real ceiling is normally two. On the advisor tool (Messages API, beta, header `advisor-tool-2026-03-01`), `max_uses` counts the executor model's calls to the advisor model across a whole turn. A request continues the turn if its last message contains only `tool_result` blocks or if it resumes after `pause_turn`, and advisor calls from earlier requests in that turn still count.

```json
{"type": "advisor_20260301", "name": "advisor", "model": "claude-opus-5-6", "max_uses": 2}
```

Resumable Messages, in beta, behave differently. If the shop resumes a turn with a resumption token, `max_uses` applies to each request, so that turn can exceed two advisor calls in total.